# Annotated history: one tool round on Claude Haiku 5.5

The outline below shows messages that a harness appended during a coding session on Claude Haiku 5.5 through the Claude API. While a test tool was running, the user typed a correction.

```
assistant   tool_use (run the tests)
user        tool_result (test output)
            text ("Skip the integration tests.")
system      harness reminder
```

**The user's correction.** It sits in a `text` block after the last `tool_result`, inside the same `user` message. Claude Haiku 5.5 and Claude Sonnet 5.5 are trained to resist prompt injection through tool results, so they can treat a system message that directly follows a tool result as untrusted and ignore it. The user's words should not travel that way.

**The reminder.** It is a separate mid-conversation system message placed after the `user` message, and it never shares a block with the user's words. On Claude Sonnet 5.5, do not send one after every tool result, because that model can then ignore the developer's instructions and reminders.

**Effect on thinking.** Claude checks that the history before a replayed `thinking` block is unchanged. Both additions only append, so neither disturbs that check.

Later the session needs a shared `AGENTS.md` that others can edit and the user would not expect Claude to trust. One option is to tell Claude to read it with a tool, without quoting its text. The other is for the harness to append the call after the next user message:

```
user        next message
assistant   tool_use (declared file-reading tool, id A)
user        tool_result (tool_use_id A, file text)
```

Nothing comes between the two appended messages. They stay in the history, and a revised file arrives as another pair with a new `id`.